Priya runs the email-agent demo from the anthropics/claude-agent-sdk-demos repository to sort vendor mail for a small catering business. She wants a running list of supplier orders that stays around and that she can look at and work with. So far she has been copying details out of the agent's chat replies into a spreadsheet.

The demo's UI State and Components System is built for this. It lets a developer create persistent, interactive UI components that display and manipulate structured data in the email agent. For Priya's order list, a developer describes the shape of the data in a UI state template, writes a React component that draws it, registers that component, and adds an action that updates the data. The state is kept in SQLite, and the component receives the current state together with an `onAction` function for triggering actions.